**We maintain a Python backend and a TypeScript worker. What's the current SDK method for cached Claude requests in each?**

It's the same one in both: the regular `client.messages.create(...)`, with no beta prefix. Prompt caching is available on `client.messages`, and you opt in by including `cache_control` in the request. Search both codebases for the outdated forms and replace them.

Python SDK:

```python
# Outdated
client.beta.prompt_caching.messages.create(**params)

# Use this
client.messages.create(**params)
```

TypeScript SDK:

```typescript
// Outdated
client.beta.promptCaching.messages.create(/* ... */);

// Use this
client.messages.create(/* ... */);
```

Left in place, the old calls can fail after an SDK upgrade. Python raises `AttributeError: 'Beta' object has no attribute 'prompt_caching'`, and TypeScript throws `TypeError: Cannot read properties of undefined (reading 'messages')`.